A brewery's lone developer scripted the original machine that connects Claude to the production scheduling tools. The script prepares the network, runs the initial setup and schedules certificate renewal. Now she wants a backup machine and plans to run the whole script again.

Only part of it applies when adding a Docker Compose host to an existing MCP tunnel in Claude Enterprise. The new host must meet the Docker Compose prerequisites, including its own IP allowlist entry and outbound connections, so the network preparation stays.

Setup and the renewal schedule come out, because neither should run on an added host. An added host uses the server certificate and certificate authority of the first host, the one set up first. When setup issued that certificate, only the first host renews it, and each new certificate gets copied to the added host.